**`ignoreViolations` in the TypeScript Agent SDK**

`ignoreViolations` is a field of `SandboxSettings`, the `sandbox` option of `query()` in the TypeScript Agent SDK. It names violations to leave out of the sandbox's violation report. The type is `Record<string, string[]>` and the default is `undefined`. Each key matches part of a command, or is `*` for every command. Each value lists text to match in a violation line. This setting hides violations that mention `/etc/hosts`:

```typescript
sandbox: {
  enabled: true,
  ignoreViolations: { "*": ['/etc/hosts'] }
}
```